Late in the afternoon, a junior developer has reworked a signup form and has not committed anything yet. He is unsure which cases to check and would like to catch problems before asking teammates for a review.

The Qlane plugin for Claude has a component for this stage, `test-local-changes`. Its entry in the Claude marketplace listing says it tests uncommitted local changes before a pull request is opened. It works in two steps. First, it asks Qlane, the AI QA tool behind the plugin, to plan what should be tested for the current diff, which is the set of differences the developer has made in the code. Second, it exercises those planned cases against the running app by driving the browser. For the junior developer, that means the form changes are tried in the running app while they are still local.